Six phrases serve as the triggers for one skill in the partner-built Zoom plugin for Claude: "react native meeting sdk", "zoom react native", "meetingsdk-react-native", "join meeting in react native", "start meeting with zak" and "zoom mobile sdk wrapper". They belong to `zoom-meeting-sdk-react-native`, the skill for embedding Zoom meetings in React Native apps, found in the GitHub repository anthropics/knowledge-work-plugins. Alongside those phrases, its metadata carries the setting `user-invocable: false`.